A principal has the purchase price, the debt package and three modeled outcomes for a deal, and wants to know how a committee paper separates what the fund pays from what it may earn. The ic-memo skill in Anthropic's `anthropics/financial-services` repository uses two sections of 1 page each in its investment committee memo format.

Section VI, Deal Terms & Structure, covers enterprise value and implied multiples, sources & uses, capital structure/leverage, and key legal terms. Section VII, Returns Analysis, presents base, upside and downside scenarios, with IRR (internal rate of return) and MOIC (multiple on invested capital) across them. It also gives the key assumptions driving returns and a sensitivity analysis.

The principal's price and debt package go in section VI, and the three modeled outcomes in section VII.